**Questions from a platform team automating Claude Platform administration**

*Our services are written in several languages. Where are the workspace endpoints in each Anthropic SDK?*

Workspaces, which divide an organization's API usage, are managed through the Admin API. The general SDK path, as written in Python, is `client.organization.workspaces`. Java and Rust use method calls, `client.organization().workspaces()`. Go and C# capitalize the names, `client.Organization.Workspaces`. PHP uses arrows, `$client->organization->workspaces`.

*Can our production workspace key call those endpoints?*

No. Any key limited to one workspace fails here, workspace keys included. Three kinds of credential work: a Console Admin API key, an `org:admin` access token, or an organization-scoped personal or service account key. The last kind carries whatever permissions its user or service account has.

*One business unit runs on Claude Platform on AWS and another on Claude Models on Google Cloud (Anthropic managed). Does the same setup apply?*

Those units take a different route. For workspace management there, point the calls at the cloud platform's own base URL and use its credentials.

*Will our Admin API key also let us manage MCP tunnels?*

Tunnel management uses no API key at all. Obtain an access token with `workspace:manage_tunnels` through Workload Identity Federation and use that.

*A developer can see tunnels in the Claude Console but cannot edit them. Is something broken?*

That is the expected behavior. Organization developers may view MCP tunnels in the Console, and changing them there is reserved for members holding the admin organization role.